The organizers of a company's #random channel ask their Slack administrator, Tomás, to stop Claude from taking part there. His first idea is to delete the channel's Claude configuration altogether.

That can backfire. In the Claude Tag API (in beta, for Claude Enterprise plans), a removed channel falls back to its workspace's settings, and those settings can switch Claude on again. Removal is also irreversible. The way to keep Claude out is to leave the channel set up and change its `enabled` setting to `false`:

```bash
curl -X POST \
  "https://api.anthropic.com/v1/organizations/claude_tag/slack_channels/$CHANNEL_ID" \
  -H "content-type: application/json" \
  -H "x-api-key: $ANTHROPIC_API_KEY" \
  -H "anthropic-version: 2026-10-21" \
  -H "anthropic-beta: experimental-claude-tag-2026-10-21" \
  -d '{"settings": {"enabled": false}}'
```

`CHANNEL_ID` is the channel's Claude Tag `id`, starting with `slch_`. A channel shared across Enterprise Grid workspaces needs other controls to keep Claude out.